Sofia loaded her first Claude Code mod with `--plugin-dir`, yet no command, drawing or behavior change shows up. She wants to know whether Claude Code loaded the mod's code at all.

The `mods active` line in `/plugin` tells her. If it doesn't name her mod, the mod's hooks module didn't load. When the reason is that Claude Code refused it, the debug log (start the session with `claude --debug`) holds a line beginning with `hooks module`, then the mod's name, then `not loaded:` and the reason:

```text
hooks module first-mod@inline not loaded: disableAllHooks in managed settings
```

The text after `not loaded:` is what Sofia needs to interpret. In this example, for a mod loaded with `--plugin-dir`, it means her organization turned off hooks from installed plugins. If the log has no `not loaded:` line for her mod, she looks at other causes, such as a Claude Code version that is too old.